**A cancellation for something already done**

While reading the logs of his team's Model Context Protocol (MCP) server, a site reliability engineer spots an odd sequence. The server answered request `"88"`, and a moment later the client told it to cancel request `"88"`. He opens a bug against the client team.

The sequence is permitted. In MCP version 2026-07-28, a client cancels an earlier request by sending the `notifications/cancelled` notification. The targeted request SHOULD still be in flight, but because of communication latency the notification MAY arrive after the request has already finished. A user who clicks cancel just as the server completes its work can produce exactly this log.

The engineer can close the bug if timing explains it. The server code should expect a `notifications/cancelled` message whose `requestId` names a completed request, because this late arrival is always possible.